# Troubleshooting: MCP tunnel token activities that do not line up

These entries cover token events in the Compliance API activity feed, `GET /v1/compliance/activities`.

**Symptom: a `tunnel_token_minted` activity has no `tunnel_id`.**
Nothing is wrong. The activity records that an access token for MCP tunnels was created, and `tunnel_id` is filled only when the token is limited to one tunnel. Its absence tells you that the token has no single-tunnel limit.

**Symptom: a revoked token shows no name.**
The `token_name` on `tunnel_token_revoked` is the name the administrator gave the token when creating it, if any. It is optional, as it is on `tunnel_token_minted`. Match a revocation to its creation through `token_id`, which both activities always include.

**Symptom: a report reads `token_id` from `tunnel_token_revealed` and gets nothing.**
That activity has different fields and a different meaning. It records that the Cloudflare connector secret for a tunnel was revealed to the caller, and it carries `tunnel_id` and `tunnel_token_id`. The field `token_id` belongs to the minted and revoked activities for access tokens.

**Quick reference**

| Activity type | What happened | Always present |
|---|---|---|
| `tunnel_token_minted` | An access token for MCP tunnels was created | `token_id` |
| `tunnel_token_revoked` | An access token for MCP tunnels was revoked | `token_id` |
| `tunnel_token_revealed` | A tunnel's Cloudflare connector secret was revealed to the caller | `tunnel_id`, `tunnel_token_id` |

**Symptom: an expected event is missing from a short page.**
Pages can contain fewer than `limit` activities while `has_more` is still `true`. Keep requesting pages until it is `false`.